The inventory-planner skill in Anthropic's small-business plugin sets two rules that guard its reorder math. First, a period when an item was out of stock must not be counted as zero demand, since it is suppressed demand and it biases everything downstream. Second, a reorder must never be sized without subtracting the stock that is already inbound.